# Code review: a model configuration for Claude Desktop on 3P

A teammate proposes these managed-configuration values for Claude Desktop on 3P (third-party), aiming to block every Claude Opus 5.x model and show discounted costs. The rates are placeholders.

```json
{
  "deniedModels": ["opus-5"],
  "defaultModelEffort": "maximum",
  "inferenceModelPricingEnabled": true,
  "inferenceModelPricingMultiplier": 85,
  "inferenceModelPricing": [
    { "name": "claude-sonnet-5", "inputPerMtok": 2, "outputPerMtok": 9 }
  ]
}
```

**`deniedModels` (since 20.10192.0): wrong pattern.** The text `opus-5` is neither a family word nor a version ID, so it matches only a model or deployment named exactly `opus-5`. Write `claude-opus-5` to disable every 5.x version. For one version, `claude-opus-5-5` works with any date or provider prefix. For a whole family, use `opus`, `sonnet`, `haiku`, or `fable`. Custom-named deployments are also matched by `behavesAs`, the model-list field naming the Claude model behind an ID.

**`defaultModelEffort` (since 2.110.0): invalid value.** The choices are `low`, `medium`, `high`, `xhigh`, and `max`. The key overrides Anthropic's recommended effort for the default model only. No `inferenceModels` list is set here, so that model is the first in the picker. Should it lack the requested level, the nearest lower one is used, or its lowest level when nothing is lower.

**`inferenceModelPricingMultiplier` (since 1.37937.0): out of range.** The value lies between 0 and 1, so 85% of the price is `0.85`. It scales every estimated cost on the Usage page and has no effect while `inferenceModelPricingEnabled` is off.

**`inferenceModelPricing` (since 1.37937.0): incomplete entry.** `cacheReadPerMtok` and `cacheWritePerMtok` are required alongside `name`, `inputPerMtok`, and `outputPerMtok`. All rates are USD per million tokens and replace Anthropic list price, and the write rate covers both 5-minute and 1-hour cache writes. No extra rows are needed for dated or provider forms of `claude-sonnet-5`, since a built-in Claude ID covers them.